**Who calculates the quote in a Claude chatbot?**

When a customer asks Anthropic's example insurance chatbot for a quote, the number comes from the developer's Python code. Claude (`claude-opus-5-6` in that example) only indicates which tool to use and what arguments to pass, such as the vehicle's make and the driver's age. The application reads that signal and runs its own `get_quote` function:

```python
def get_quote(make, model, year, mileage, driver_age):
    """Returns the premium per month in USD"""
    time.sleep(1)
    return 100
```

The object sent to the Claude API that makes this signal possible, without executing anything itself, is the client-side tool definition.